**Idle sessions not deleted, or console settings reverted, in Claude Desktop on Linux**

Automatic deletion of idle sessions can stay off on a Linux device, and a device managed through the Enterprise Admin Console can return to file-based settings the next time it launches. Both symptoms fit a managed file that defines a connection, and so remains in force, but contains a key unknown to that Claude Desktop version. Other features that depend on reading every key can be affected too. Check `/etc/claude-desktop/managed-settings.json`, and update devices before adding newer keys.